# Remote video compared with screen share in the Zoom Video SDK for Web

The event-handling guide in the Zoom plugin for Claude renders remote video and shared screens in a similar way. An event announces a start or a stop, and the app attaches or detaches a view for that `userId`. Attaching returns an element that the app appends to the page. The names differ between the two cases.

| | Remote video | Screen share |
|---|---|---|
| Event | `peer-video-state-change` | `active-share-change` |
| Payload | `{ action, userId }` | `{ state, userId }` |
| Start signal | `action` is 'Start' | `state` is 'Active' |
| Attach call | `stream.attachVideo(userId, VideoQuality.Video_360P)` | `stream.attachShareView(userId)` |
| Stop signal | `action` is 'Stop' | any other `state` |
| Detach call | `stream.detachVideo(userId)` | `stream.detachShareView(userId)` |
| After detaching | empty the container | hide the share view |

All four calls are awaited in these two handlers. A video element goes into a container that belongs to one participant, while a shared screen goes into `share-container`. The guide flags the remote video event as critical.

Video has a second cleanup path in the guide. When a participant leaves the session, the `user-removed` handler takes down their UI and detaches their video, swallowing any error:

```javascript
client.on('user-removed', (payload) => {
  payload.forEach(user => {
    console.log('Left:', user.displayName);
    removeParticipantUI(user.userId);
    // Clean up their video
    stream.detachVideo(user.userId).catch(() => {});
  });
});
```

Two more video events report status, and the guide's examples only log them. `video-capturing-change` covers local capture, whose `state` is 'Started', 'Stopped' or 'Failed'. `video-dimension-change` reports a new video size through `width`, `height` and `type`.